**A spreadsheet column that doesn't match the tag key**

An import script might take `Cost Center` from a spreadsheet header and send it in `tags`, while the tag key's `key` is `cost center`. Those don't match in the Claude Admin API's beta project tag endpoints. Data from two systems can differ more subtly: an accented city name encoded in one Unicode form and the same name in another form are two values. Both outcomes follow from the exact match rule, which is case-sensitive and covers names and values alike.